Wealth.com is a plugin listed in the Claude marketplace on claude.com. It brings estate-planning intelligence into Claude for financial advisors and their teams. The listing describes it as a way to bring clients' estate plans, tax returns and documents into Claude, along with instant snapshots, risk analysis and advisor-ready summaries.